**Troubleshooting: 400 errors in a Managed Agents multiagent setup**

This entry applies to Claude Managed Agents (beta) agents whose `multiagent` block has type `multiagent_20261001`, a type that Amazon Bedrock doesn't accept. The lead agent is the one a session runs. Its `subagents.predefined_agents` and `workflows.predefined_agents` lists name the saved agents that can receive work.

**The 400 arrives when creating or updating the lead agent.**

- *A nested coordinator.* Look at each listed agent's definition. If one has `multiagent` set, validation rejects the request, because only a single level of delegation is allowed. List an agent without that block instead.
- *Mixed inference geographies.* Compare `inference_geo` in the `model` of each agent definition. The lead and all agents in both lists have to pin an identical geography, or else none may pin one. One pinned agent among unpinned ones is a mismatch, whichever list it sits in.

**The 400 arrives when creating the session.**

- *An override changed a geography pin.* The geography check runs again whenever a session-create override alters any of the pins, so an agent that saved cleanly can still be rejected here.
- *An MCP host isn't allowed.* When the environment is `limited`, every MCP server declared by the lead or by an agent in either list needs its host in `allowed_hosts`. Inspect the listed agents as well as the lead, since a subagent's server triggers the same failure. You can add the missing host, or disable the check by setting `allow_mcp_servers` to `true` in the environment's networking.